**With tool search, can I keep `navigate` and `screenshot` loaded and defer only the browser actions I rarely need?**

That split isn't allowed. In the browser use tool (`browser_toolset_20260801`), `defer_loading` is written per member inside `configs`, but it controls whether the toolset's definition is deferred for tool search, and it has to resolve to the same value on every enabled member. The default is `false`.

So deferral is all or nothing across the enabled members. If you leave the four optional members (`file_upload`, `javascript_exec`, `read_console`, `read_network`) disabled, deferring the toolset means setting `"defer_loading": true` on each of the other 27. A member you omit from `configs` keeps the default of `false`, which would conflict with the ones you set to `true`.